**Q: We're moving users from a sideloaded manifest to the store listing of the Claude Office add-in. What happens to their chat history when we switch?**

It stays where it is. The README for Anthropic's claude-for-msft-365-install plugin states that changing the add-in does not move or delete the data. The add-in's storage is keyed by the origin the add-in is served from, not by add-in ID. Because of that, replacing the manifest, reinstalling, or moving between a sideloaded manifest and the store listing all leave the data in place. The events that do call for an export beforehand are rebuilding a machine and, on Windows especially, clearing the Office add-in cache.